Who should be allowed to run which Terraform files? An operations lead at a weather alerts service is deciding that for the team's Claude setup on Google Cloud, and she first looks for the key that she is supposed to hand out.

With `platform = "google_cloud"`, which selects Claude Models on Google Cloud (Anthropic managed), the Anthropic Terraform provider authenticates with Application Default Credentials, the Google credentials found in the environment where Terraform runs. Access depends on the account behind those credentials, which needs an IAM role on the project named in `google_cloud_project`.

Some resources ask for more. Those that act on the whole organization, such as `anthropic_external_key` and `anthropic_workspace`, need the `roles/claude.admin` role. A configuration containing this resource has to run under an account that holds it:

```hcl
resource "anthropic_workspace" "alerts" {
  name = "alerts"
}
```

She grants `roles/claude.admin` to the account that applies organization-wide resources.